**Fetching one memory by its ID on Amazon Bedrock**

A client that needs one particular memory from a memory store issues a GET request whose path ends in that memory's ID. The store's ID goes in place of `{memory_store_id}`, and the memory's ID replaces `{memory_id}`:

```
GET /anthropic/v1/memory_stores/{memory_store_id}/memories/{memory_id}
```

This call is documented as Retrieve a Memory in the Memories (Amazon Bedrock) beta API reference on the Claude platform docs.